**Q: Where does `cache_control` go for a tool defined inside a Claude system message?**

You have two places and must pick one. With the `inline-tools-2026-09-15` beta header on the Messages API, a `tool_addition` block in a `role: "system"` message wraps a `tool_definition`. The `cache_control` field, which marks a prompt cache breakpoint, can sit on the `tool_addition` block itself or inside the `definition`. Setting it in both is not allowed.

Whichever you choose, the marker counts toward the request's breakpoint limit, so budget for it with your other breakpoints. A deferred definition, one with `defer_loading: true`, can't carry `cache_control`.